Leftover memory store directories under `/mnt/memory/`, together with agent edits that never reached the store, are what a self-hosted Claude Managed Agents worker leaves when it gets no chance to clean up. A gracefully stopped worker would have uploaded the changed files and removed those directories. The cause of the lost edits and stale directories is a worker that was killed, since a killed worker runs no teardown. This holds for the beta memory store support on self-hosted environments.